Ingrid builds the website for a regional museum. She wants Claude to check its own changes by running the project's tests in the cloud, but the tests need npm packages that have to be downloaded from the internet first.

Claude Code on the web, which Anthropic now calls cloud sessions, runs every task in an isolated sandbox with network and filesystem restrictions. It also lets users add custom network configuration, which chooses the domains Claude Code can connect to from its sandbox.

Anthropic's own example, given on October 20, 2025, matches Ingrid's case: a user can allow Claude to download npm packages over the internet so that it can run tests and validate changes. Her step is to add network configuration that permits the domains those downloads need.